**Q: I'm new to this plugin and curious what the checking step looks like. What does a math-olympiad verifier actually get asked about a proof?**

It gets asked about particular errors. The math-olympiad skill, from Anthropic's claude-plugins-official repository, uses what it calls pattern-specific attacks. A verifier, the agent that tries to break a proposed proof, is not asked "is this correct?" The question takes the form "does this make the #40 mistake? the #4 mistake?", where each number identifies a specific kind of error. The skill states the principle behind this as "Specific beats generic." A 7-category refutation taxonomy gives the verifier a checklist to work through. The skill's 12 adversarial checks are kept in `references/verifier_patterns.md`.